**If I connect Claude to Samsara, it only sees what my own login can see, right? It doesn't get the whole company's data?**

Right, with the Samsara MCP plugin Claude's view matches yours. You sign in with your own Samsara account using OAuth, a standard sign-in authorization method. Access then follows your Samsara role-based permissions, meaning the permissions attached to your role in Samsara. According to the plugin's listing in the Claude marketplace, Claude only sees what you can already see in the Samsara dashboard. Data that your role can't view in the dashboard is not visible to Claude through the plugin either.